**I assumed the Plotly Cloud plugin for Claude only handles the first deployment, and that I'd need to go somewhere else to look after the app afterwards. Is that how it works?**

No, the plugin's scope goes beyond deployment. According to its listing in the Claude marketplace, Plotly Cloud lets Claude do three things with interactive Dash data apps: create them, deploy them, and manage them. The listing says that all three happen without you leaving the chat.

The plugin's tool names reflect the management side. Alongside `create_app` and `publish_app`, it provides tools such as `list_apps`, `get_app_status`, `get_app_logs`, `stop_app` and `delete_app`.